A marketing agency has an agent produce a social media digest on a recurring schedule. Nobody is present when the runs start, so the developer has no creation call of her own in which to put a spending limit. She also wants to lift the limit during campaign launches and bring it back later.

Claude Managed Agents scheduled deployments can carry a budget. The deployment's budget is copied onto each session it fires, so every run gets a hard cap on list cost, its consumption priced at public list rates.

The update rules differ between the two levels. A deployment budget can be cleared and re-added, which suits her campaign plan: clear it for the launch and add it again afterwards. A budget on an individual session is stricter. It can be set only at creation, and once removed from that session it can never be re-added.